**I replaced a Claude Tag credential's secret via the API and expected a "rotated" event plus a new ID. I got neither. Is something wrong?**

Nothing is wrong; the outcome depends on how the secret was replaced. A request to the Claude Tag API (beta, Claude Enterprise organizations only) records `ccr_agent_proxy_credential_updated` in the Activity Feed, and the credential's `id` stays the same.

What you expected happens when a person enters a secret in claude.ai. The feed then records `ccr_agent_proxy_credential_rotated`, and the credential receives a new `id`. That event holds the new value in `credential_id` and the old one in `previous_credential_id`. If your scripts store credential IDs, account for the ID changing after someone enters a secret in claude.ai.